**Q: Claude Agent SDK, Python, custom tool. What goes in `input_schema`? One of my params is optional and another only allows a few fixed values.**

For your case, pass a full JSON Schema dict. The Claude Agent SDK's `@tool` decorator accepts `input_schema` in two forms in Python.

The short form is a dict that maps parameter names to types, and the Agent SDK converts it to JSON Schema for you:

```python
{"latitude": float}
```

The other form is a complete JSON Schema dict, which is the one to use when you need enums, ranges, optional fields, or nested objects. An optional parameter and a fixed list of allowed values (an enum) both fall in that group. For tools whose inputs need none of those features, the name-to-type dict does the job.